# Decision guide: removing Anthropic's access to an EFS bucket on Amazon S3

With Enterprise Frontier Safeguards (EFS, beta) on Claude Platform, Anthropic reaches a customer-owned Amazon S3 bucket through the bucket's IAM roles. Removing those roles ends the access, and it is the final step of retiring a bucket. The method depends on one question: which tool created the roles?

**If CloudFormation created them,** delete the bucket's stack. Your deploy command shows the stack name, which is `anthropic-storage-<RoleDigest>`, or `anthropic-storage-<organization ID>` in a setup with fixed role names. The bucket and its key survive the deletion. A second deployment of the template won't give Anthropic access again, so speak with your Anthropic account team before you select that bucket for a workspace.

**If Terraform created them,** remove only the roles and their policies. Go to the folder that holds the bucket's Terraform file, and run the removal command found in the file's header, supplying the region and values from your setup. Warnings about `-target` are expected. Type `yes` only after confirming that each resource in the plan is an `aws_iam_role` or an `aws_iam_role_policy`. Applying later creates the roles again. A plain `terraform destroy` with no `-target` is not a shortcut: it fails and destroys nothing, since `prevent_destroy` is set on the key, the bucket, its settings and its bucket policy.

**If your own tooling created them,** use it to delete that bucket's IAM roles.

**What remains under all three methods:** Sealed Safety Data stays in the bucket until you delete it yourself. Where the bucket holds Transcripts and Safety Cases, its lifecycle rules go on expiring those files until you change the rules.